**I've administered paid Enterprise software for years, and free tiers usually strip out reporting. Since Claude for Teachers costs our district nothing, I take it we can't see usage?**

That assumption doesn't hold here. Admins of a Claude for Teachers school or district organization can track usage, and they do it in Organization settings. The organization is a free Claude Enterprise organization for US K-12 schools and districts, and it comes with the standard Enterprise admin controls, usage tracking among them. Staff in the organization get the same usage allowance as an individual Claude for Teachers account. Claude for Teachers is free for verified US K-12 educators through July 30, 2028, whether teachers sign up individually or through a school or district organization.